**A colleague says I shouldn't grab the audio, video or chat controllers from the Zoom Windows Meeting SDK until the meeting has actually been joined. Correct?**

Your colleague is right. `GetMeetingAudioController()`, `GetMeetingVideoController()` and `GetMeetingChatController()` should be called on the meeting service only after the `onMeetingStatusChanged` callback reports `MEETING_STATUS_INMEETING`. According to the Zoom plugin's Windows Meeting SDK guide, they return `nullptr` before that status. The guide's example therefore calls `SetupControllers()`, its function for fetching the controllers, from inside that status case:

```cpp
case MEETING_STATUS_INMEETING:
    g_inMeeting = true;
    SetupControllers();  // NOW safe to get controllers
    break;
```